One clause in a new regulation can be read two ways, and an attorney at a media company hopes her assistant will settle it and then carry out the resulting policy changes.

The reg-gap-analysis skill in the privacy-legal plugin of Anthropic's claude-for-legal repository does neither. It does not interpret ambiguous regulatory language authoritatively. When a regulation is unclear, it tells Claude to say so in this form:

> "Section X could be read as [A] or [B]. [A] is the conservative read. Suggest outside counsel if this is material."

She gets the possible readings, an indication of which one is conservative, and a suggestion to bring in outside counsel if the issue is material.

The skill also does not implement fixes. It plans them, producing a gap list and a remediation plan with owners and dates, and carrying out that plan falls outside the skill.